Consider a self-hosted Claude Managed Agents server on the `gateway` provider with the `vertex-raw-predict` format and the default `streaming` setting, which is off for that format. Brief answers arrive, while lengthy ones fail. Because these replies don't stream, the remedy is to let the model gateway and its proxies wait longer. Their read timeouts should be raised until they match the server's `limits.model_call_timeout`, 20 minutes unless it was changed.